**Bash sandboxing in Claude Code**

Bash sandboxing is the Claude Code feature that confines the shell commands Claude runs. While it is on, those commands execute inside a sandbox that sets two kinds of limits. The first covers the places where a command can write. The second covers the hosts a command can reach, where a host means a website or a server. A command that tries to write outside the permitted locations, or to contact a host the sandbox blocks, fails with an error.